**Q: I want a recurring Claude Code job to look over work I haven't committed yet. Which scheduling option can see it?**

Use a desktop scheduled task. It runs on your own machine by way of the desktop app, which makes it the best match whenever a recurring task needs direct access to local files, to tools on that machine, or to uncommitted changes.

The other ways to schedule Claude Code suit different needs. Cloud scheduled tasks are for jobs that should run while your computer is off, GitHub Actions runs in your CI pipeline, and the `/loop` command is for quick polling within an open CLI session.